Olu administers Claude Desktop centrally for an engineering firm whose LLM gateway isn't yet relaying the model provider's safety decisions. He sees a switch in the off position and can't tell whether "off" was ever saved.

In the Enterprise Admin Console, he opens **Organization settings**, goes to the **Connection** page under **Desktop 3P**, and finds the **Server-side Auto mode checks** switch. It decides whether the provider or Claude Code's built-in safety check reviews Claude's actions in Auto mode, until the built-in check ends on February 16, 2027.

The row's label answers his question. If the switch is off and the row shows **Reset to default**, the console already stores the setting as off. If the switch shows off without that label, he turns it on and then off. Then he clicks **Save changes**. The change takes effect once each user quits and reopens Claude Desktop.